**`remaining` and the summary you insert**

`remaining`, the carried-over figure in a Claude `task_budget` (beta header `task-budgets-2026-03-13`), is `total` minus tokens spent on messages that your code removed during compaction. A summary written in place of those messages is not part of that spent figure. The same goes for any other content still present in the messages you send, since the server counts those tokens against the advisory budget itself. With a `total` of 100,000, removed messages worth 30,000 tokens and a 2,000-token summary, the value to send is 70,000, not 68,000.